**`web_fetch`: version limits and third-party retention**

`web_fetch`, the web fetch tool on Claude's `/v1/messages` endpoint, is eligible for zero data retention (ZDR) but not for HIPAA readiness. Versions `web_fetch_20260209` and later are not eligible for Legacy ZDR or Enterprise Frontier Safeguards ZDR (beta) by default, because they use dynamic filtering, which relies on code execution. Set this on the tool to turn filtering off:

```json
"allowed_callers": ["direct"]
```

Website publishers might retain request data, such as fetched URLs and request metadata, under their own policies.